**Q: What goes to frontline support and what goes to senior support when Claude triages with the customer-support plugin?**

The ticket-triage skill in Anthropic's customer-support plugin calls these two queues Tier 1 (frontline support) and Tier 2 (senior support), and it routes by category and complexity.

Tier 1 receives how-to questions, known issues with documented solutions, billing inquiries and password resets. Tier 2 takes bugs requiring investigation, complex configuration, integration troubleshooting and account issues.

One distinction is easy to miss: a password reset stays with Tier 1, while account issues are listed under Tier 2.